# Worked example: from an ignored comment to an opened merge request

A developer wants Claude to turn a GitLab issue into a merge request (MR) with Claude Code for GitLab CI/CD, a beta integration maintained by GitLab. She comments `/claude fix the failing date test` on the issue, and nothing happens.

Her first mistake is the prefix. The integration expects a comment that contains `@claude`, not `/claude`, so she posts `@claude fix the failing date test`.

No reply arrives, so she checks whether a pipeline was triggered at all. Pipelines for this integration start manually, on an MR event, or through a note event listener or webhook. None started, because the project's mention trigger had never been configured. She configures it and comments again.

This time the job runs, but it neither opens an MR nor writes a comment. That symptom has three checks, and she takes them in turn.

1. **Token.** `CI_JOB_TOKEN` must have sufficient permissions for the project. Hers does not, so she switches to the other option, a Project Access Token with the `api` scope.
2. **Tool.** The `mcp__gitlab` tool has to be enabled in `--allowedTools`. She adds it to the list:

   ```bash
   --allowedTools "Bash Read Edit Write mcp__gitlab"
   ```

3. **Context.** The job must either run in the context of the MR or receive enough context through the `AI_FLOW_*` variables. Her request began on an issue with no MR yet, so she confirms that those variables are filled in.

The next run opens the MR, which she reviews like any other contributor's work.